The Zoho Books connector lacks several kinds of data, according to the month-end-prep skill in Anthropic's Small Business plugin. It does not hold bills or vendor payments. It has no bank transactions or bank feed, and no journals. It offers no reports of any kind, which rules out P&L, cash flow and aging. The skill tells Claude to state this in the close packet, since an accountant needs to know which parts came from the connector and which came from an export.